**Our research agent uses web fetch and tool search. How do I estimate its tokens beforehand with Claude's count endpoint?**

You can't pre-count that request. `messages/count_tokens` on the Claude API returns an `invalid_request_error` when a request includes web search, web fetch, code execution or tool search, and it does the same for requests that use MCP servers through the MCP connector. For these, send the real request to the Messages API and look at the `usage` object in the response, which reports the tokens used. That makes the measurement something you collect after the call. Among server tools, only the advisor tool can be included in a token count.